**Claude went quiet overnight on a busy repository**

Before leaving work, Kwame, a QA engineer, had Claude Code reacting to every finished build. In the morning the terminal is still open, but Claude stopped reacting partway through the night.

He was using MCP events, a public beta in Claude Code v2.1.345 or later in which Claude subscribes to events from an MCP (Model Context Protocol) server. Claude stops responding to events after 20 responses without a message from the user. To resume, Kwame sends a message.

Ending the subscription is a different action. He can ask Claude to stop it, or run `/tasks`, select the subscription, and press `x`. Exiting Claude Code ends it too, and so does running `/clear`, which is worth remembering before he clears a long conversation.